Noura is troubleshooting a server that runs Claude Code cloud sessions for her agency, and the normal log output isn't telling her enough. She guessed at an environment variable name for verbosity and added it to her deployment, and nothing changed.

The self-hosted runner, the process that executes sessions in a self-hosted environment (public beta, Team and Enterprise plans), sets its logging level with `--log-level <level>`. It accepts two values: `info`, which is the default, and `debug`. Most runner flags have a matching environment variable, but this one has none, so the setting has to go on the command line.

```bash
claude self-hosted-runner \
  --environment-secret-file /etc/runner/secret \
  --log-level debug
```

To return to the default level, Noura removes the flag or passes `--log-level info`.